**Q: Our NGO is based in a middle-income country. A colleague says we would pay less for Claude for Nonprofits than a charity in a wealthier country would. Is she right?**

She is. Claude for Nonprofits, Anthropic's offering for nonprofit organizations, provides Team and Enterprise plans at nonprofit rates, and Anthropic reserves the deepest discounts for nonprofits in low- and middle-income countries. On the Team plan, which covers organizations purchasing 2-150 seats, the "Nonprofit standard" price is listed at $8 per user per month, while "Nonprofit access" for nonprofits based in low- or middle-income countries is $3 per user per month. Those prices don't include applicable tax, usage limits apply, and Anthropic says prices and plans are subject to change at its discretion.